S3 event notifications replace the Claude Platform alert instructions when Enterprise Frontier Safeguards (EFS) runs on Amazon Bedrock. They are what to use for alerts about new Safety Cases. A Safety Case is raised when automated review finds possible misuse, and on Bedrock it comes only as a file, placed in the bucket under `review-cases/`. A response is due within 7 calendar days of the Case's arrival.